# Exercises: how long to hold a Claude API wait call

With async tools on the Claude API (supported models only), Claude calls the wait tool to pause for a slow call's result. The application may *hold* that call, meaning leave it unanswered for a while. Output sent after a call's first result is a *late result*. Each exercise asks for the hold time and Anthropic's recommended answer, which the API doesn't check.

**1. `max_wait_seconds` is 300, Claude sends `timeout_seconds` of 900, and the job stays busy.**
Hold for 300 seconds, the smaller value, then answer `No news. The wait ended after 300 seconds.` Your code runs the timer. The API only tells Claude `max_wait_seconds`, and it doesn't act on `timeout_seconds`.

**2. The setup is the same, but a progress update is ready at 40 seconds.**
Stop holding and answer `A result arrived.`, which fits a running or a final late result. A user message would also end the hold early.

**3. Neither value is set.**
There is no limit, so consider choosing one. A wait that outlasts the cache's lifetime loses the cache.

**4. Every call has already ended.**
Don't hold, because no result can come. Answer `No call is running.`

**5. The response also contains an MCP connector call with no result, and a job is running with nothing to report.**
Don't hold. One message answers every call of a response, so holding would delay the other tool's first result. The same goes for a server tool call with no result or another custom tool call. Answer `No news. The wait ended after 0 seconds.`

**6. A job has hung, and the limit has passed three times.**
Each limit ends one wait only, and Claude can call `wait` again. To give up on the job, end the call.